To start building with Claude in a Rust project, a developer runs the following command:

```
cargo add anthropic
```

The package named `anthropic` comes from crates.io. What this command installs is Anthropic's Rust SDK (software development kit) for the Claude API, announced as a public beta on December 16, 2026.